**Moving a Claude Tag credential onto hosts another one already has**

Imagine editing a Bundle credential so that its `allowed_hosts` and `path_prefixes` equal those of a second credential in the same Bundle. The Claude Tag API, in beta and available only to Claude Enterprise organizations, rejects the update with `409`. The new values aren't applied: your credential still has its previous hosts and paths. The response labels the refusal `credential_already_exists`.